"What will my pod be called when it shows up at Anthropic?" asks a developer building a recruiting tool that drafts interview questions with the Claude API. She has to write a matching rule and does not want to guess the string.

With Workload Identity Federation (WIF), the pod authenticates using a Kubernetes projected service account token, a JWT signed by the cluster. Its `sub` claim always follows one pattern:

```text
system:serviceaccount:<namespace>:<service-account>
```

The identity is built from the namespace and the Kubernetes service account. If her pod uses service account `inference-worker` in namespace `inference`, and the token is projected with audience `https://api.anthropic.com`, the token carries:

```text
sub: "system:serviceaccount:inference:inference-worker"
aud: ["https://api.anthropic.com"]
```

These are the two claims her federation rule matches: the `sub` value goes into `subject_prefix` and the audience goes into `audience`.